Claude for Government Web, the retired web app, gives administrators no way to export the conversations of their users. Conversations come over only through the Claude for Government Web import, and each user runs it for their own data after signing in with their work account. An administrator moving an agency to Claude Desktop therefore relies on users to bring over their own history.